**I jump between a dozen repos a week. Am I right that Claude Code lets me set instructions once and have them follow me everywhere?**

Yes, that's right. According to Anthropic's June 18, 2026 article on steering Claude Code, every file-based method of instructing Claude Code has a user-level counterpart, and it is loaded for every Claude Code session regardless of which repository you are in. So you don't need to copy an instruction into each project. The article recommends using local files for personal preferences, with "always use semantic commit messages" as its example. Project-level files serve another purpose: they hold preferences that are team-wide but specific to a given codebase.